**Decision guide: can your deployment use workload authorization grants?**

Workload authorization grants (WAG) are a beta feature of self-hosted Claude Managed Agents. They suit the case where an agent must call an MCP server guarded by an authorization server, and you want your server to fetch a per-agent OAuth access token rather than rely on a token you provide. Work through these questions before committing.

*Do you have self-hosted access?* If not, your Anthropic account team is the place to request it.

*Is the deployment ready?* Every server needs the latest release. You also need an issuer and signing key used by no other deployment, and an API client pointed at your server.

*Is there a suitable authorization server?* It has to be one that fits grants. The open-source server Keycloak is an option with extra setup.

*Does the MCP server qualify?* Its transport must be streamable HTTP, and its URL must be `https` with neither a query nor a `%` character. `https://mcp.example.com/tickets` passes. The same URL with a query string appended does not.

*Are the needed ports safe to open?* You must never allow a port on which a service trusts requests coming from your network. Ask the owner of the authorization server and the owner of the MCP server to confirm that no port needed for grants has such a service, and get both answers before allowing any hosts. When either owner can't confirm, the standard setup doesn't cover your situation, and you should stop.